A quant team can query an analyst assistant in plain English, run the research loop with agents, replicate papers on its internal data, or explore and backtest signals in the firm's own data and tools. Those four activities are the main use cases for Claude in front-office quantitative research as listed by "The AI Investment Firm", Anthropic's guide.